A solutions consultant is writing onboarding notes for a client whose sales team uses Close CRM with Claude. He wants the exact names of the tools that begin with "fetch" so that the notes match what the client will see.

The Close MCP server, which links Close to Claude via the Model Context Protocol (MCP), lists nine such tools in its Claude marketplace entry:

- `fetch_contact`
- `fetch_lead`
- `fetch_lead_status`
- `fetch_lead_smart_view`
- `fetch_opportunity`
- `fetch_opportunity_status`
- `fetch_pipeline_and_opportunity_statuses`
- `fetch_email_template`
- `fetch_sms_template`

By name, one concerns contacts, three concern leads, three concern opportunities or pipelines, and two concern message templates, for email and SMS. His notes can add that Claude reads Close data based on the user's Close permissions.